**Q: I'm new to Claude Code and got an error when I gave it a large PDF. How do I find out what counts as too big?**

A: The error message itself should tell you if you are on Claude Code 2.1.31 or later. That version, released on February 4, 2026, improved the PDF and request size error messages to show the actual limits, which it gave as 100 pages and 20MB. If you only need part of the document, Claude Code 2.1.30 (February 3, 2026) had added a `pages` parameter to the Read tool for reading a specific page range of a PDF, for example `pages: "1-5"`.